Missing data about sessions on Claude Enterprise users' machines has several possible explanations in the Compliance API. A conversation started moments ago may simply be in processing, which typically takes minutes, so its absence does not prove it went uncaptured. When listings or captured content are unavailable for a while, the local session endpoints respond with 503. When the feature is not available to the parent organization at all, the list, retrieve, and messages endpoints each respond with 404 and the text `Local sessions are not available.`